When the question is how Meta Ads spend is pacing, how cost targets look, what constrains delivery, or whether a proposed reallocation holds up, the Facebook Ads Optimizer - Automations.app plugin in the Claude marketplace has a skill that reviews those points without altering the account or its budgets. Its name is facebook-ads-budget-bidding.